# Worked example: verifying text sent to a connector

A reviewer is reading a remote session transcript from the Compliance API, which serves these transcripts to Claude Enterprise organizations. The organization is one where Claude can pass connector text through a file. One `tool_use` block's `input` has a reference shaped like `sha256:<hash>:<path>` where a long text argument would be, and the matching `tool_result` closes with an entry that begins `[Text from file sha256:<hash>:<path>]` and continues with the text. Each such reference normally gets its own entry.

**Get the whole entry.** Entries are cut at 10,000 bytes by default, and verification needs an untruncated one, so the reviewer refetches with a higher cap:

```bash
curl --fail-with-body -sS -G \
  "https://api.anthropic.com/v1/compliance/apps/sessions/remote/cse_01WpQrStUvXyZaBcDeFgHjK6/messages" \
  -H "x-api-key: $ANTHROPIC_COMPLIANCE_ACCESS_KEY" \
  -H "anthropic-version: 2026-10-21" \
  --data-urlencode "tool_result_max_bytes=-1"
```

**Compare hashes.** A tool's own output can imitate an entry. This Python function drops the first line, computes SHA-256 over the remaining UTF-8 text, and compares it with the hash taken from `input`, assuming that the hash is written in lowercase hexadecimal:

```python
import hashlib

def matches(entry_text, hash_from_input):
    body = entry_text.split("\n", 1)[1]
    return hashlib.sha256(body.encode("utf-8")).hexdigest() == hash_from_input
```

**Interpret an absent entry.** Had no entry appeared, possible reasons include a denied call, a user stopping Claude while it ran, an edit to the text before sending, or a self-hosted runner pool. A reference for a file upload or attachment gets no entry.

The check covers sent text only, because saved connector results come with no hash.